An accountant who wants Claude's help while staying inside a spreadsheet can chat with it in a panel beside the cells, ask about the numbers and request changes in plain language. Claude reads the workbook's contents and carries out the edits as the exchange goes on. The product that provides this sidebar is Claude in Excel.